The single-start guarantee of Claude Managed Agents (beta) live previews limits what one stream connection sends for a previewed event. For any given `event_id`, the connection emits `event_start`, the announcement of an upcoming event's `type` and `id`, at most once. The buffered event, such as the complete `agent.message`, is the last thing that the connection delivers for that `id`. A client can therefore create one scratch buffer per `id` and drop it when the buffered event appears, knowing that the same connection sends nothing more for it.